A grader needs an artifact to score, and some scheduled jobs never make one. An agent in Claude Managed Agents (beta) that wakes on a cron schedule to file new tickets, escalate urgent ones or close finished ones does its work inside an outside system's records. Starting that run with `user.define_outcome` would give the grader nothing to examine. The deployment's `initial_events`, the events that kick off each run, should begin with `user.message` for this kind of job.